Canto, a digital asset management company moving to agents on Claude, reconciled conflicting data across its Salesforce, finance, and support systems so that agents could operate reliably. What counted as a "product" was different in each system, largely because each vendor uses its own taxonomy. CEO Wain Kellum told Anthropic that agents can't operate reliably on data that disagrees with itself. He said most AI roadmaps underestimate this work and advised planning for it explicitly.